Event funding, ready-to-use content, swag and promotion through Anthropic's channels are the four things Anthropic covers for local gatherings of people who build with Claude. Those gatherings take the form of meetups, workshops and hackathons in the host's city. Around the world, Claude Community Events are hosted by members of Anthropic's Claude Community Ambassadors program.